**What are my options for showing text inside Claude Code from a mod's background job, without starting a turn?**

Three mods API calls put text in different places:

* `$.ui.status(text)` shows one line under the prompt that stays until you change it. It starts with `⚠` and the mod's name, as in `⚠ my-mod: checks: 3 passing`.
* `$.ui.toast(text)` shows a notification with the mod's name that disappears after a few seconds. In fullscreen rendering it's a box at the top right, and in the classic renderer it's one line at the right under the prompt.
* `$.ui.log(text)` adds a dim transcript line with the mod's name, as in `my-mod: build finished`. Claude doesn't read it.

In the VS Code extension, status lines and toasts show above the prompt box instead, and log lines show in the conversation.